**When Claude Code rejects an entire server-managed payload**

Suppose an organization's server-delivered policy is invalid throughout: each setting fails validation, no key falls back to a stricter value, and at least one key is something besides the retention keys `cleanupPeriodDays` and `desktopSessionCleanupPeriodDays`. Claude Code then uses none of it and does not overwrite the cached settings. A client enforcing fail-closed startup exits. Otherwise `claude doctor`, `/status` and the startup notice report a failed load, state the policy the session is running on, and give the cause `no setting in the server response could be applied as written`.